**Two labels, one request, both or neither**

Giving a claude.ai project its cost code and its team takes a single request to the beta Admin API for Claude Enterprise project tags. The outcome is either that both labels are applied or, if one is refused, that nothing on the project changes. Any third label that the project already has is untouched, since only named tags are affected. Python SDK users get this behavior from `projects.tags.update`:

```python
import anthropic

client = anthropic.Anthropic()

project_tags = client.beta.organization.apps.projects.tags.update(
    "claude_proj_01KGp4eZNug9ri4kE35RSppq",
    tags={"cost_code": "CC-4410", "team": "research"},
)
```